**I run Claude Code with `DO_NOT_TRACK` set. Anything to look at before I follow the "Trusted devices now required" prompt?**

Yes. Remote Control, the Claude Code feature for continuing a local session from claude.ai/code or the Claude mobile app, has a requirement that concerns two variables: `DISABLE_TELEMETRY` and `DO_NOT_TRACK`. If you have set either of them, check that requirement before you start a new session in response to `Trusted devices now required — run /remote-control to start a new session`.

After checking, run `/remote-control` at the Claude Code prompt in your terminal and open the new session from your phone or browser. Your local session keeps running without Remote Control in the meantime.